**Q: Is the advisor's beta header just the tool type string, `advisor_20260301`? I was about to paste that into my header config.**

No, those are two separate identifiers that go in different places. The beta header that the Messages API requires for the advisor tool is `advisor-tool-2026-03-01`, written with hyphens. The string `advisor_20260301`, written with an underscore, is the tool type, and it belongs in the tool definition inside the request's `tools`. A Messages API request that lets an executor model consult a higher-intelligence advisor model needs both of them: the tool entry of type `advisor_20260301`, and the `advisor-tool-2026-03-01` header, because the advisor tool is in beta.